**Four benefits of MCP prompts**

Prompts on a Model Context Protocol (MCP) server are pre-built instruction templates for clients, and they bring four key benefits:

- **Consistency:** users get reliable results every time.
- **Expertise:** the author can encode domain knowledge into the prompt.
- **Reusability:** multiple client applications can use the same prompts.
- **Maintenance:** updating a prompt in one place improves all clients.